**Q: My agent on Amazon Bedrock makes unrelated tool calls one after another, even though nothing connects them. Is my setup broken?**

Not necessarily. According to the Claude Academy course "Claude with Amazon Bedrock", some versions of Claude don't parallelize tool calls as much as you would expect. Given two independent calls, those versions often make them sequentially, which is less efficient than making them simultaneously.

The capability itself exists, since one assistant message from Claude can contain several tool use parts (individual tool requests). What varies is how readily a version uses it. The course's remedy is a batch tool: a tool you define, named `batch_tool`, that accepts a list of other tool calls. Offering it greatly increases the chances that Claude groups the independent calls into a single message.